**I assumed a Claude Tag channel picks up its reply mode from the workspace. Should `sources.reply_mode` ever name the workspace?**

No. The reply mode, which controls how Claude takes part in a Slack channel (`automatic`, `mention_only`, `always_awake` or `thread`), is stored only on a channel, and no settings level passes one on. In the beta Claude Tag API, `sources.reply_mode` on a Slack channel object names the channel itself when the channel stores a reply mode.

With `include_inherited=true`, which makes the object show the settings that apply in the channel, a channel with no stored mode has a `sources.reply_mode` of type `default`. A channel that stores no mode has Claude follow the reply mode chosen in Slack, if one was chosen, and `automatic` otherwise.